Marta is privacy counsel at a software company. She has just installed a new legal assistant and has a gap before her next meeting, so she wants to know what the first conversation will ask of her and how long it takes.

The privacy-legal plugin in Anthropic's claude-for-legal GitHub repository begins with a setup skill called `cold-start-interview`, run with:

```
/privacy-legal:cold-start-interview
```

The skill scripts Claude's opening. Claude says it will help with DPAs (data processing agreements), DSARs (data subject access requests), PIAs (privacy impact assessments), and "keeping an eye on when the regs move under you." Before any of that, it needs to learn "what kind of privacy shop this is," and it estimates ten minutes. The skill's reason is that privacy practices vary wildly by company: a B2B SaaS processor has almost nothing in common with a consumer app controller.